Some use cases need something visual and interactive that plain text and structured data cannot provide. As of 2025-11-21, a Model Context Protocol server had no standard route for sending such an interface to a host, which left many of those use cases blocked. SEP-1865, created on that date, named this gap as its motivation and proposed the MCP Apps extension to close it.